**If I start from the Chat SDK quickstart and later need a Discord bot, I'm rewriting the handler, right?**

No, the handler stays. In the Claude Managed Agents (beta) Chat SDK quickstart, the part you swap is the Vercel Chat SDK adapter. Changing it moves the same handler from the browser chat to Slack, Teams, Discord or WhatsApp.

As shipped, the app is a browser-based research analyst in which each conversation is one persistent session, that is, one running agent instance. The agent loop, the transcript and the sandboxed tools live in that managed session server-side, while the chat framework only renders the surface. The code is in `managed-agents/chat-sdk` in the `anthropics/claude-quickstarts` repository on GitHub.